The anthropics/financial-services repository lists a URL for each MCP data connector, the servers that give Claude access to a provider's data. Six of the entries are:

- Daloopa: `https://mcp.daloopa.com/server/mcp`
- Morningstar: `https://mcp.morningstar.com/mcp`
- S&P Global: `https://kfinance.kensho.com/integrations/mcp`
- FactSet: `https://mcp.factset.com/mcp`
- Moody's: `https://api.moodys.com/genai-ready-data/m1/mcp`
- MT Newswires: `https://vast-mcp.blueskyapi.com/mtnewswires`

A provider may require a subscription or API key before its MCP server can be used.